# Frequently asked questions before adopting Managed Agents permission policies

**What do permission policies govern?** In Claude Managed Agents, a permission policy decides which tool calls can run. Policies reach three kinds of tools: the agent toolset, MCP toolsets (tools from a connected MCP server), and custom tools.

**Does my code have any part in enforcing them?** For custom tools it does. Your application executes those tools itself, so it should look at the outcome of each custom tool call first and run the call only after that check.

**How many policies can I choose from?** There are three. Under `auto`, the server determines whether to allow the call, deny it, or ask you. Under `always_ask`, every call waits until you approve it. Under `always_allow`, calls run with no check.

**Is the feature generally available?** No. Claude Managed Agents is in beta, and its beta header is `managed-agents-2026-04-01`.

**Where can I use it?** The beta is offered on the Claude API, Amazon Bedrock, Claude Platform on AWS, and Claude Models on Google Cloud (Anthropic managed). Some permission policy behavior works differently on Amazon Bedrock.

**Which models are supported?**

- Fable: `claude-fable-5-2`, `claude-fable-5-1`, `claude-fable-5`
- Mythos: `claude-mythos-5-2`, `claude-mythos-5-1`, `claude-mythos-5`, `claude-mythos-preview`
- Opus: `claude-opus-5-6`, `claude-opus-5-5`, `claude-opus-5`, `claude-opus-4-8`, `claude-opus-4-7`, `claude-opus-4-6`, `claude-opus-4-5-20251101`
- Sonnet: `claude-sonnet-5-6`, `claude-sonnet-5-5`, `claude-sonnet-5`, `claude-sonnet-4-6`
- Haiku: `claude-haiku-5-5`, `claude-haiku-4-5-20251001`